Dominic Elm, Founding Engineer at StackBlitz, described what Bolt's prototypes are meant to be: "The idea is that Bolt can generate a prototype that is not just a throwaway. You can take it and hand it to an engineer and they can ship that code almost as-is to production and just connect the business logic to the components." He said the goal is to integrate PMs and designers into the development lifecycle so that they can contribute to production code.